A smart-home agent uses the Python SDK's tool runner, the helper that executes Claude's tool calls. A user asks it to dim the lights and lock the door. The response still lists the dimming call, yet the lights never change.

The response stopped with `schema_enforcement_failed`, which models later than Claude 5.5 can return when structured outputs on the Claude API don't match their schema. Earlier tool calls can survive in such a response, but the tool runner in the Python and TypeScript SDKs leaves them unexecuted, apart from some exceptions. This fits the recovery rule of discarding the response.

When the runner also has an output format, it can raise what `client.messages.parse()` raises: `pydantic.ValidationError` in Python or `AnthropicError` in TypeScript. The agent should catch that error and resend the request itself, as the SDK doesn't retry.